"Can our login service keep its own subdomain?" asks Tomás, a network administrator at a hospital supplier. His Claude connector runs behind an MCP tunnel at `https://docs.abc123.tunnel.anthropic.com/mcp`, and he wants colleagues signed in without consent screens.

Enterprise Managed Auth (Claude Team and Enterprise plans) does this by exchanging a signed identity assertion for an access token at the authorization server. His tunnel domain is `abc123.tunnel.anthropic.com`, and the hosts of `issuer` and `token_endpoint` decide the result.

Claude signs users in when both are on `docs.abc123.tunnel.anthropic.com`, or both are on `auth.abc123.tunnel.anthropic.com`. A separate subdomain on the same tunnel is therefore fine.

Claude refuses the sign-in when:

- both are on another tunnel, such as `auth.xyz789.tunnel.anthropic.com`
- `issuer` is on `auth.abc123.tunnel.anthropic.com` but `token_endpoint` is on `auth.example.com`
- `issuer` is on `auth.example.com` or `auth.example.corp`, whatever host `token_endpoint` uses